Two different failures appear in the logs of a furniture-assembly helper when it resends a refused Claude request to another model: some are 400s, and some are 529s saying that redemption is temporarily unavailable. The developer currently reacts to both by dropping the discount token.

Fallback credit, a Claude Platform beta (`fallback-credit-2026-07-01`), bills such a retry at cache read prices when it sends the refusal's token, and the two errors call for different handling. A 400 means the API rejected this retry, so the code moves to the next, simpler one. The 529 keeps the token, and the SDK retries it. The Python handler therefore names a single exception:

```python
try:
    response = client.beta.messages.create(
        model="claude-opus-4-8",
        max_tokens=1024,
        cache_control={"type": "ephemeral"},
        messages=messages,
        fallback_credit_token=token,
        betas=["fallback-credit-2026-07-01"],
    )
except anthropic.BadRequestError:
    ...  # step down to the simpler retry
```